**Worked example: gaps in the Fairview layout**

The floor layout contract of the claude-for-manufacturing plugin illustrates its format with a site called Fairview. The `daily-production-report` skill reads such a layout to draw a floor view of machines and their figures. An excerpt:

```
- **Layout version:** 1
- **Contract version:** 2
- **Aspect:** 1.60
- **Zones:** Cell A (0.03,0.06,0.44,0.40); Cell B (0.53,0.06,0.44,0.40); Cell C (0.03,0.54,0.44,0.40); Cell D (0.53,0.54,0.44,0.40)

| Label | Asset | Asset name | Box | Zone | Read | Status | Confirmed at |
|---|---|---|---|---|---|---|---|
| Puma 7 | DOOSAN-PUMA-07 | Doosan Puma 7 | 0.27,0.64,0.16,0.22 | Cell C | clear | confirmed | 2026-11-10 |
```

As written, none of the four cells has outline points, the optional list that follows the box for an irregular zone. The skill therefore draws each cell as its `x,y,w,h` box.

Suppose the `Aspect` line, the drawing's width divided by its height, were gone. The skill would use the bounding box of all zones, here Cells A to D.

Next, take away the `Contract version` line (or `Layout version`). The layout would be read as version 1. If the table also had no `Read` column, Puma 7 would count as `clear`. If it had no `Status` column, Puma 7 would count as `proposed` and would draw no figures until someone confirmed it again.

Finally, keep the layout intact and suppose the report's figures block has no row for `DOOSAN-PUMA-07`. Puma 7 appears in grey, marked "No data". It is excluded from every average, and the contract says it is never displayed as 0%.